**How to go from brand guidelines to a licensed file with the Getty Images MCP server**

The Getty Images MCP server is an integration, listed in the Claude marketplace, that brings Getty Images content into a Claude conversation. The steps below follow the features that its listing describes.

**Before starting.** Check that you have a Getty Images Premium Access subscription or Editorial Subscription permission. One of the two must already be in place.

**Step 1: Share your brand guidelines.** Give the guidelines in the conversation. The listing says that this lets you quickly find options that fit your palette, style, and tone.

**Step 2: Read the rights on each candidate.** For any image or video, the server shows usage rights and restrictions directly in the conversation, according to the listing. The purpose of this check is to learn what is cleared for use before anything is downloaded, so do it while the choice is still open.

**Step 3: Authenticate.** Sign in with your Getty Images account. Authentication comes ahead of the download.

**Step 4: License and download.** The listing treats these two actions as a single step. A fully licensed file goes straight into your workflow, and no separate visit to gettyimages.com is needed.

A designer choosing a banner photograph, for instance, would share the company's guidelines, look over the options that suit its palette, read the restrictions on the preferred photograph, and then authenticate and download the licensed file.